# What stays on the device in Claude Desktop on 3P, and what leaves it

Claude Desktop on third-party (3P), the mode of Claude Desktop that sends model inference to a provider the organization configures, keeps much of its state on the user's machine. Conversation history is stored on the device. Together with connecting to your cloud provider for inference and data residency in multiple regions, this is one of three things that 3P offers and Claude Enterprise does not.

Memory follows the same pattern: it is held on the device rather than on Anthropic infrastructure. Chat on 3P does not offer nightly summary generation.

Sessions are local too, with Code sessions over SSH as the exception. Long processes and scheduled tasks therefore run only while the device is awake. When a sleeping device causes a scheduled task to be missed, the task runs once the device wakes up.

Local storage does not mean that content never travels. In Claude Desktop 19.56994.0 or later, Claude can search the user's earlier chats and tasks on the device. Whatever Claude reads in such a search joins the conversation, and the conversation goes to the organization's inference provider. How data is handled at that inference endpoint depends on which provider was configured.

A separate stream goes to Anthropic. By default the app sends crash reports and product analytics there. That telemetry includes neither prompt content nor response content, and managed configuration can disable it completely.